**`ReadResourceRequest` in MCP**

`ReadResourceRequest` is the request that a Model Context Protocol (MCP) client sends to read a resource, which is data that an MCP server exposes. The request contains a URI, and that URI acts like an address for the resource the client wants to access. The MCP server then responds with the data. This exchange is the request-response pattern that MCP resources follow. For example, a request with the URI `docs://documents` reads the resource defined at that address.